**Q: When Claude creates or deletes something through the Orshot connector, where does that happen? Whose account is it working in?**

It works in yours. According to Orshot's listing in the Claude marketplace, "Every action happens in your own Orshot workspace, isolated to your account via OAuth." OAuth is the authorization standard that lets you grant an application access to an account, and you authorize with your Orshot account when you set up the connector. Because the statement covers every action, it applies equally to creating a template, rendering an image, PDF or video, and deleting a brand asset. The isolation claim is Orshot's own description of its connector.